Plans for a family reunion have shifted by a month, and a hotel receptionist needs to withdraw the leave he asked for and request new dates. He wants to know which actions are on offer if he handles this in Claude, given that his hotel uses isolved.

The isolved People Cloud connector for Claude lists four tools, all of them named for time off:

```
get_time_off_requests
get_time_off_summary
cancel_time_off_request
submit_time_off_request
```

Going by their names, two retrieve information and two take action. `get_time_off_requests` and `get_time_off_summary` match looking up his requests and his time off summary. `cancel_time_off_request` matches withdrawing the old request, and `submit_time_off_request` matches filing the new one.

The connector only accesses data that his role is authorized to see, and its capabilities vary based on his employer's isolved configuration and enabled services.